Anthropic's February 2026 AI Fluency Index covered only part of the 4D AI Fluency Framework, which defines 24 behaviors of safe and effective human-AI collaboration. The study assessed the 11 behavioral indicators that can be observed directly in Claude.ai conversations. Every behavior related to the responsible and ethical use of AI outputs occurs outside those conversations, so the index did not capture any of them.